**`sandbox.filesystem.ask`**

`sandbox.filesystem.ask` is a Claude Code sandbox setting for paths that sandboxed commands can't open until you allow them on a prompt. A command running in the sandbox has no access to such a path at first, and your approval on the prompt is what lets it open the path. The setting was added in version 2.1.354, released December 21, 2026.